Priya is contributing to the Anthropic Python SDK (anthropics/anthropic-sdk-python). She has written a method that releases resources on a synchronous class and now needs the matching method on its asynchronous counterpart. Her habit from other libraries is to put an "a" in front of the name.

The repository's CLAUDE.md contributor guide rules that habit out. Sync and async live in separate classes, such as `Anthropic` and `AsyncAnthropic`, and a method on an `Async*` class keeps the name of the sync method. The async client therefore has `AsyncAnthropic.close()`, not `aclose()`, and the `a<name>` pattern isn't used.

There is one exception. The name `aclose` appears only where an outside protocol names it, for example `httpx2.AsyncByteStream`. Unless Priya's class is implementing such a protocol, her async method takes exactly the same name as its sync twin.